MCP tasks, the long jobs that a Model Context Protocol server runs itself, work outside the cloud only in the kinds of Claude Code session for which Anthropic has turned them on. Terminal CLI sessions, Agent SDK sessions and GitHub Actions runs have them on v2.1.304 or later. A stricter rule applies when feature-flag fetching is off, for example on Amazon Bedrock or with telemetry turned off: you then need an interactive terminal session on Claude Code v2.1.317 or later.